An agent running on Claude Managed Agents reaches Claude Haiku 5.5 by a route of its own, namely that product's steps for moving an agent to a new model. Applications that send requests through the Messages API take the other route. For them, the list of code changes to work through, grouped by starting model, is the Claude Haiku 5.5 migration checklist.